**Hand-written schemas after a Python SDK upgrade**

Some Python applications keep their JSON schema as a plain dictionary instead of a Pydantic model. Once such an application runs on v1.0 or later of the Anthropic Python SDK, a structured outputs call written with `output_format={...}` stops with a `TypeError`. The problem is the argument that holds the dictionary. Moving the schema into `output_config` is the fix.